An engineer at a logistics company runs an orchestrator that launches many subagents, each connected to several tool servers. His logs show every subagent asking every server for its tool catalog again, and he wonders whether making per-connection state optional would stop the repetition.

SEP-2567 (created 2026-03-11, status Final), the Model Context Protocol (MCP) proposal that removes sessions, explains why it would not. A client cannot know in advance whether a server opts into session-scoped mutation of its lists, so it has to re-fetch `tools/list` per session per server, even though few servers opt in. The `O(subagents × servers)` cost comes from sessions being possible, not from their being used. With sessions removed, list results have no session to vary against, which gives his client something stable to cache. SEP-2549 covers how long to cache, through a server-advertised TTL on list responses.